**Q: The renewal steps say to look at our connect tokens, but our MCP tunnel's page in claude.ai has no such section. Is the page broken?**

Probably not. A missing **Connect tokens** section is one of the signs of a research preview tunnel. In Claude Enterprise, the page for such a tunnel does at least one of these things:

* It shows a **Beta** badge.
* It shows **Beta token**.
* It has no **Connect tokens** section.

Since yours matches, read the guidance on upgrading from research preview before you start the standard expiry and renewal procedures. One task takes priority over that reading: if a tunnel credential has leaked, respond to the leak first, even on a research preview tunnel.